The effort parameter on the Claude API tunes Claude's intelligence against token spend, letting you trade capability for faster speed and lower cost. Claude Opus 4.8 has five effort levels: `max`, `xhigh`, `high`, `medium`, and `low`. The setting is likely more important for Claude Opus 4.8 than it was for any earlier Opus model, so try different levels actively when you upgrade.